Kwame is the only IT administrator at an architecture studio, and he keeps an inventory of every integration the staff use. The office manager wants to link Claude to the studio's HR system, so Kwame needs to write down exactly which callable functions the integration would give an assistant.

The integration is the Zoho People MCP connector on the Claude Marketplace, which lets AI assistants access and manage employee and HR data using natural language. Its listing shows those functions under the heading Tools, and there are four:

```
ZohoMCP_executeTool
ZohoMCP_getFeatures
ZohoMCP_getSchema
ZohoMCP_listTools
```

All four names begin with the prefix `ZohoMCP_`. Kwame copies them into his inventory exactly as written, capitalization included, under the entry for Zoho People. Beside them he notes what the listing says the connector can manage: employee records, attendance, leave, timesheets and HR-related information.